To work out why the Claude Tag API (beta, Claude Enterprise organizations only) won't edit a Bundle credential, ask three questions. Is its `auth.type` outside the types that the API can add? Does it carry a setting that has no counterpart in the API? Is Claude unable to use it because approval is pending or it isn't enabled in claude.ai? A yes to any of them means that the credential has `read_only` set to `true`.